**I'm new to this. When Anthropic talks about an "artifact" in Claude for Legal, is that just a saved document?**

It's more than a document. Anthropic describes artifacts as interactive tools, such as trackers and dashboards, that teams can use and share in Claude. For legal work, Anthropic introduced a legal gallery on October 28, 2026, which holds artifacts built for specific tasks. Examples that Anthropic gives include reviewing a stack of contracts, tracking regulatory changes, and taking in legal requests from the business.